A technical writer assembles a template from several pieces: a short instruction, a screenshot and a long reference file. She has been prefixing notes such as "IMPORTANT" and "updated Tuesday" to the wording itself so that the receiving app can tell the pieces apart. The Model Context Protocol (MCP), version 2026-07-28, offers annotations for this purpose.

Annotations are optional metadata attached to the content of a prompt message, where a prompt is a message template that an MCP server exposes to clients. They carry three kinds of information: audience, priority and modification times. Every content type in a prompt message supports them, namely text, image, audio, resource links and embedded resources. Her instruction, her screenshot and her reference file can therefore each carry their own metadata. Since annotations are optional, pieces that need none can go without.